**Q: If I cancel my Claude subscription or delete my account, the usage credits I bought get paid back automatically, right?**

No. Usage credit purchases on paid Claude plans are non-refundable, and that remains true when you cancel the subscription or delete the account. Exceptions exist where local law gives you a right to a refund of unused credits, and in cases of fraud. If one of those applies to you, make the request the same way as a plan refund: log in, click your initials or name in the lower left corner, select "Help" and "Get help," open the messenger, click "Send us a message" and "Accept," and choose "Claude Refund Request."